**Zero cache hits at launch: expected for a Claude request with four breakpoints**

An engineer ships a research agent with four `cache_control` markers, runs it once, and sees no tokens read from the cache. That result is normal for the first request in Claude prompt caching. All four segments, meaning the tool definitions, the instructions, the RAG documents and the conversation history, are being written for the first time. In the Messages API usage object, their combined tokens show up under `cache_creation_input_tokens`, while `cache_read_input_tokens` shows 0.